**Q: We've submitted plenty of proposals. I assume reusing an old one as the starting point is acceptable?**

It is, with a condition. The grant-rfp-writer skill in Anthropic's Small Business plugin tells Claude to pull the closest prior response and adapt it. Its drafting reference says this is how experienced bidders hit volume, and that the reused language has usually already survived an evaluation.

The condition is "Adapt, do not paste." Copied text has three reliable failures: the wrong agency name survives, an outdated number survives, or the requirement it answered last time is not the one being asked now. The skill therefore calls for reading every reused paragraph against the current requirement.